"Which stretch of work did this slow lookup belong to?" An on-call engineer for a warehouse-restocking agent wants that answer from the trace. Her home-made script guesses by matching each tool call to the model request just before it, and the guesses are often wrong.

The trace already records the relationship. In a Claude Managed Agents session with async tools (beta, header `managed-agents-2026-04-01`), a call that the API runs has an OpenTelemetry span whose parent is the turn span in which the call runs. A turn span covers one period in the `running` status.

She can drop the timestamp matching and follow each call's parent link to its turn span. Matching by time is unreliable because a call's span can overlap model requests. Two gaps remain: a script has no span, and a call that has no event has none either.